**Which plan and device allow spoken conversations with Claude**

No paid subscription is needed to speak with Claude and hear its replies. Free users have this ability, and so do people on Pro, Max, Ultra, Team, and Enterprise. A phone running Claude Mobile on iOS or Android is the device it was designed to work best on, while Claude Desktop and the web also offer it. The feature is called voice mode. Apple Watch owners can talk with Claude from the watch too.